Under the heading "What are we?", Part 1 of the `cold-start-interview` skill in Anthropic's product-legal plugin (anthropics/claude-for-legal) gathers basic facts about the company. Claude asks what the company makes, who uses it, and whether it is consumer, B2B or both. It asks whether the industry is regulated and under which regimes, whether there are regulators the user is "on a first-name basis with," and whether any consent decrees or investigations are active. If the product is international, it asks which countries matter most for legal calibration.